Claude Console (Claude Platform) organizations have no access to seven areas of the Claude Admin API: groups, custom roles, plugins, project tags, Claude Tag, Claude Academy enrollments and spend limits. Those endpoints belong to Claude Enterprise (claude.ai) organizations only. On the Enterprise side, project tags and Claude Tag are in beta, custom roles are read-only, and Claude Academy enrollments exclude organizations with HIPAA readiness enabled.